`UpdateSkill` escapes two wildcard denies on Claude Platform on AWS. The IAM action authorizes `POST /v1/skills/{id}/versions`, which a deny on `aws-external-anthropic:Create*` still allows, and `DELETE /v1/skills/{id}/versions/{version}`, which a deny on `aws-external-anthropic:Delete*` still allows. `CreateSkill` covers `POST /v1/skills` and `DeleteSkill` covers `DELETE /v1/skills/{id}`; neither applies to individual versions. Every write route under `/v1/skills` is blocked by denying these three:

```text
CreateSkill
UpdateSkill
DeleteSkill
```